A production integration with Anthropic's Compliance API rests on three design choices. The first is how it consumes the Activity Feed, the stream of recorded activities for an organization. The second is how its output correlates with a security information and event management (SIEM) system. The third is where long-term copies of activity and content are kept. None of the three depends on the endpoints themselves, so each is a tradeoff for the integrating team to evaluate.